# Design note: preparing SSH hosts for `/resume` on Amazon Bedrock

`/resume` lets Claude Desktop users (version 6.28899.6 or later) on Amazon Bedrock continue Claude Code sessions saved on a Linux or macOS SSH host. No configuration key belongs to the feature. It arrives with a Claude Desktop update wherever its conditions hold, so the preparation happens on hosts and in release management.

**One SSH user per person.** People on a shared login see one another's sessions. When one of them selects a colleague's session, Claude Desktop copies it to that person's device and then writes in the colleague's file.

**Only the SSH user may write to `~/.claude`.** Claude Desktop's file check covers owner and mode, nothing finer, and it applies only on a host that can tell who owns a file. There, a session file is refused if another user owns it or if its group or everyone can write to it. The check runs at selection and again at the first message.

**The host stays held to Amazon Bedrock.** Any Claude Code managed settings that the host has now, or receives later, must contain an `allowedProviders` list with only `bedrock` and `mantle`, or contain no such list and set `"parentSettingsBehavior": "merge"`. A launcher, the program that a host names to start Claude Code, must keep passing on every option and variable. If either lapses, a resumed conversation is no longer held to Amazon Bedrock, and no message reports it. Claude Desktop checks the host's provider up to the first message, and repeats the check only when the host's address is edited.

**Devices don't roll back.** Once a user has resumed a session this way, keep that device off earlier Claude Desktop releases, which start a resumed session without these checks.